**"Enable tool search" in the Enterprise admin console**

"Enable tool search" is the console option to turn off when an Enterprise admin console gateway rejects tool search requests from Claude Code. Sessions at such a gateway began sending those requests in version 2.1.359 (January 5, 2027). The advice to switch the option off applies when the gateway refuses the requests with an error other than 400 or 422.